**Check before adding a Claude Tag channel resource in Terraform**

*Q: Honestly, I'm not sure whether a coworker already configured Claude in our #incidents Slack channel. Can I just write the Terraform resource and see what happens?*

Find out first. Look the channel up with the Claude Tag API (beta, Claude Enterprise only) before you add an `anthropic_beta_claude_tag_slack_channel` resource, then act on the result:

- **Not returned:** go ahead and add the resource.
- **Returned:** the channel is already set up. Either import it into Terraform, or write out each setting you want to keep.

The lookup matters because on a channel that's already set up, the first apply clears stored settings missing from the resource's `settings`, and you can't restore them.